Scrolling terminal output is how a developer of a museum audio-guide scripting tool has been following her agent, and she would prefer a live page. The console on her self-hosted Claude Managed Agents server shows a session and updates as the agent works.

The console needs single sign-on, so her Docker Compose stack must be running with the release's mock sign-in provider (`COMPOSE_FILE=docker-compose.yml:docker-compose.oidc.yml`), with throwaway data only. Then she follows four steps:

1. Open `http://127.0.0.1:8400/` in a browser on the same machine.
2. Click **Continue with SSO**.
3. Select **alice**, the demo administrator.
4. Select **Sessions** in the sidebar, and then select the session.

The session page is interactive too: she can send the agent a message from it.